Validation of `initial_events`, the events passed while creating a Claude Managed Agents session, succeeds or fails for the list as a whole. Suppose a request holds several well-formed `user.message` events plus one `user.define_outcome` that lacks its `rubric`. The valid messages are not kept while the bad event is dropped. The entire create request is rejected, and no session is created.